**Q: Besides Console Admin API keys, can anything else on Claude Platform read Safety Case data? I'd assumed not.**

Some other keys can, under conditions that depend on what is being read.

For Safety Cases and Safety Notices, keys with `read:org_audit` have read access where the beta Safety Cases API is available. Two limits apply: the key sees only its own organization's records, and that organization must have a parent organization.

For flagged messages, the reach can be wider. In some organizations, keys with `read:org_audit` can read them, and keys with `read:compliance_user_data` can too. Some of these keys aren't confined to one organization: they reach the flagged messages of every organization under their parent organization.